Keeping a sensitive connector inside one private Slack channel, while opening specific tools and resources more broadly, is a choice admins can make about what Claude reaches and reads. The admin console lets them change it at any time. This control comes with Anthropic's Claude Tag, in which @Claude is added channel by channel.